**A failing `WorktreeCreate` hook outside git**

A `WorktreeCreate` hook in Claude Code interacts with the edit block that `worktree.bgIsolation` imposes on background sessions. With that setting at its default of `"worktree"`, `Edit` and `Write` are blocked until the session calls the `EnterWorktree` tool. When the directory is outside a git repository and the `WorktreeCreate` hook fails, the block is released, and the background session can edit the working directory in place.